# Checklist: validating download entries before they leave your executor

Applications that run Claude's browser use tool (`browser_toolset_20260801`) describe file downloads as entries in the `state_changes` array of a `browser_state` block. Run these checks on each block.

1. **Declared fields only.** All three types have `download_id` and `url`. Only `download_completed` may add `path` and `size_bytes`, and only `download_failed` may add `error`.
2. **Valid values.** `download_id` can't be empty, and `size_bytes` is an integer of zero or more.
3. **String limits.** `download_id`, `url`, `path` and `error` each stop at 4,096 characters and exclude control characters and Unicode line or paragraph separators.
4. **No duplicate IDs.** One block holds at most one entry for a `download_id`. If a file both started and finished during the call, keep `download_completed` and drop `download_started`. Never resend an event you already reported.
5. **Cleaned URL.** The remote server controls `url`, and after redirects it frequently includes signed credentials in the query string. Remove the parameters that shouldn't enter Claude's context, and sanitize the value before you report it or build a filesystem path from it.
6. **No escaping.** The API puts double quotes around `url`, `path` and `error` and escapes embedded double quotes and backslashes itself, so pass these strings unescaped.

This Python sketch covers items 3 and 5 using the standard library. It drops the entire query string, which is the bluntest choice:

```python
import unicodedata
from urllib.parse import urlsplit, urlunsplit

def within_limits(value):
    return len(value) <= 4096 and not any(
        unicodedata.category(c) in ("Cc", "Zl", "Zp") for c in value
    )

def without_query(url):
    p = urlsplit(url)
    return urlunsplit((p.scheme, p.netloc, p.path, "", ""))
```